The bucket ARN is the identifier for AWS External Storage on Claude Platform on AWS. External Storage is the Claude API's beta resource for a bucket in an organization's own cloud account. The ARN has this form:

```
arn:<partition>:s3:::<bucket_name>
```

Responses return the ARN as the storage's `id`, and requests must name AWS storage by it. Sending the `estrg_` ID of AWS storage in its place gives an `invalid_storage_arn` error with HTTP status 400.